A facilities manager clicked **Import** a few minutes ago to bring his work from Claude for Government Web, the web app, into Claude Desktop. He wants to know how to tell that it has finished and where to find last quarter's maintenance chat and the project he built for vendor quotes.

When the import finishes, the dialog in Claude Desktop reports what it brought over, and he clicks **Done** to close it. The results land in two places: imported conversations appear in the sidebar, and imported projects appear under **Projects**. The maintenance chat is therefore in the sidebar, and the vendor project is under **Projects**.

Only projects he created will be listed. Projects that other people shared with him on the web app do not come over.